`ncr-writeup` is a skill in Anthropic's Claude for Manufacturing plugin that writes up nonconformances. It handles each one in two steps that must happen in a fixed order. Scope comes first and establishes how many parts are actually suspect. Containment comes second and deals with where those parts physically are and what to do about them. The order is fixed because the scope decides how many parts containment has to go and find.